Analysts at a brokerage already use a desktop add-on that matches their general ledger against the subledger. A platform engineer is asked to run the same thing behind the firm's workflow engine, and he worries that he will end up maintaining a second copy that drifts from the first.

He does not need a second copy. In Anthropic's anthropics/financial-services repository, the GL Reconciler managed-agent template shares the same source as the `gl-reconciler` Cowork plugin. The directory `managed-agent-cookbooks/gl-reconciler` is the Managed Agent cookbook for deploying that agent through `POST /v1/agents`. Each template directory in the repository is a deploy manifest that references the canonical system prompt and skills from the matching plugin, which leaves one source of truth. Analysts install the plugin, and the engineer deploys the template.